An organization that wants Claude Code cloud sessions to execute on its own compute, instead of on Anthropic's infrastructure, follows a short sequence. Claude Code gets installed first. Next comes a named destination that sessions can be sent to, then a program that claims and executes them from inside the network, and finally a first session routed there. The destination is called an environment and the program is called a runner. Together these steps are the basic setup for self-hosted environments, a public beta feature for Team and Enterprise plans that stays off until it is enabled.